**Q: We're not verified for Claude Mythos 5 yet, so I'm prototyping on Opus 5.6 or Sonnet 5.6. What should I know about the gaps?**

Size limits won't change. Claude Opus 5.6 and Claude Sonnet 5.6 have the same 1M-token context window and 128K max output as Claude Mythos 5, and all three use always-on adaptive thinking, where the model decides how much to think.

Three things differ. Default effort on the Claude API is `medium` for Opus 5.6 and Sonnet 5.6, but `high` for Mythos 5. Their reliable knowledge cutoff is October 2026, later than January 2026 on Mythos 5. Prices per million tokens (input / output) are $4 / $20 for Opus 5.6 and $2 / $10 for Sonnet 5.6, against $10 / $50 for Mythos 5.